**Joining log events to spans**

Correlating a Claude Agent SDK log event with your application's trace requires a shared key. The run's OTLP event log records supply one whenever `TRACEPARENT`, the W3C trace context variable, is set: they carry the same trace context as your application. If some records lack the key, check the Claude Code version, since releases earlier than v2.1.212 left it off events emitted outside an active span. The fields to join on are `trace_id` and `span_id`.